**Questions and answers: gaps and errors in the corporate-legal practice profile**

The corporate-legal plugin in Anthropic's claude-for-legal repository stores a user's practice profile in a CLAUDE.md configuration file. Its cold-start-interview skill, which writes that file, includes several safeguards.

*Why do sample documents matter?* An issues memo, minutes, consents and an org chart serve as seed documents, the samples that drive format extraction. According to the skill, skipping them silently leaves every future output in a generic template rather than the house format.

*Can an unanswered question slip through unnoticed?* The skill forbids it. Before writing the profile, Claude is to review the interview and say: "Before I write your practice profile, here's what's still open: [list]. Want to fill any of these now, or leave them as placeholders?" The list gives particular attention to seed documents for each active module. A placeholder should remain only because the user chose to skip.

*What if the user misstates a legal fact?* Where Claude can sanity-check a stated deadline, threshold, jurisdiction, statute number, rule citation, case name or registration number, it is told to do so before recording it. A conflict with its understanding or with pasted material is surfaced like this: "You said the threshold is X; my understanding is Y — can you confirm which goes in the profile? `[premise flagged — verify]`" The stated reason is that one wrong fact in CLAUDE.md spreads to every later output.

*Are answers lost when setup is interrupted?* When `/corporate-legal:cold-start-interview` is run again and finds a paused configuration, the prescribed greeting is: "Welcome back. You paused at [section]. Your earlier answers are saved. Pick up where we left off, or start over?" Claude is not to repeat questions already answered.